**Finance wants Claude Tag costs by person and by team. Can we get that?**

Spend for Claude Tag, Claude working in your Slack channels, is shown per channel, not per user. On an Enterprise plan you can also pull per-user rows from the Analytics API's cost endpoint, grouped by `claude_tag_user_id`.

For team reporting, use your channel structure. When each Slack channel maps to one team, the per-channel breakdown on the Usage page reads as a per-team report, and the per-channel limits act as team budgets. One gap to know about: one-to-one direct messages from members without a connected Claude account count toward the organization-wide limit but don't show in the per-channel breakdown.